# Code review: a cost request sent with a tenant usage key

This review covers an HTTP request to the Analytics API in Claude for Government. It uses a tenant usage key (beta), which reads usage and estimated cost across a tenant's organizations.

```http
GET https://<claude-for-government-host>/gateway-api/v1/organizations/analytics/cost?starting_at=2026-10-01T09:00:00Z&ending_at=2026-11-01T09:00:00Z&group_by[]=actor&organization_ids[]=<id-copied-from-another-tenant>
x-api-key: <your-tenant-usage-key>
anthropic-beta: analytics-usage-cost-2026-08-24
```

**1. The timestamps aren't midnight UTC.** Tenant usage keys read whole days, and breaking that rule brings a 400 error with the code `whole_days_only`. Set both `starting_at` and `ending_at` to midnight UTC. Leave out `time_bucket_width`, or set it to `1d`.

**2. Grouping by member isn't supported.** With a tenant usage key, `group_by[]=actor`, `actor_ids[]` and `exclude_deleted_users` return a 400 error. When the message reads `<parameter> is not available to a tenant's key`, leave out the named parameter, or use an organization's key. Figures by member or by hour call for an organization's key.

**3. The organization ID is from elsewhere.** An ID outside this tenant leads to a 400 error with the message `organization_ids[] may only contain this tenant's organizations`. Take IDs from the `id` values in the response's `organizations` list.

The corrected request:

```http
GET https://<claude-for-government-host>/gateway-api/v1/organizations/analytics/cost?starting_at=2026-10-01T00:00:00Z&ending_at=2026-11-01T00:00:00Z&group_by[]=organization_id&organization_ids[]=org_00000000-0000-0000-0000-000000000000
x-api-key: <your-tenant-usage-key>
anthropic-beta: analytics-usage-cost-2026-08-24
```

**4. Pace the pagination.** The response includes `has_more` and `next_page`. Every further page that the script fetches takes one request from the six allowed per minute across the tenant's usage keys, and going over that rate limit returns a 429 error. The calling script needs to count page fetches along with first requests.